**Sandbox row values in `/status` (Claude Desktop SSH sessions)**

The **Sandbox** row of the **Session info** card, shown by `/status` in Claude Desktop 2.31226.0 or later when the policy includes the sandbox, has five values:

* **On · Strict**: Claude Code reports the policy's sandbox turned on and running.
* **Off · can't start**: `reason` `cannot_start` or `unsupported`.
* **Off**: `overridden`, and Claude Code reports no sandbox running.
* **On · not fully applied**: `overridden`, and Claude Code reports a sandbox that Claude Desktop can't match to the policy.
* **Couldn't check**: `unknown`.